To have Claude plan a workflow for every substantive task in Claude Code without being asked, start your sessions with ultracode on. That planning happens only if you have dynamic workflows enabled and the model you use supports the `xhigh` effort level. The setting that does it is `ultracode`, accepted in User, Project, Local, and Managed settings files. Without the key, or with `false`, sessions begin with ultracode off.

```json
{
  "ultracode": true
}
```